Priya looks after the software tools at a furniture retailer. The marketing team has asked to add a plugin for running ChatGPT ads from Claude, and she keeps an inventory of what each tool contains and which outside address it reaches.

For OpenAI Ads by Markifact, a plugin in the Claude marketplace, the "What's included" list has three items. The first is the Markifact connector, which connects to api.markifact.com. The other two are skills, named `getting-started` and `openai-ads`.

Each skill has its own purpose. The `getting-started` skill is for onboarding or guidance on the Markifact plugin's workflow. The `openai-ads` skill is for working with OpenAI Ads, meaning ads in ChatGPT, through Markifact. Priya's inventory entry records one connector to api.markifact.com and two skills.